**Our company has several Claude organizations and we configure them one by one. Can we manage the shared settings from one spot?**

Centralized management handles that, and Anthropic announced it as generally available for Claude Enterprise on November 5, 2026. It is built around the parent organization, which represents your company across its Claude Enterprise and Claude Platform organizations. The parent gets its own admin console at admin.claude.com, where every organization under it appears in one place. Admins set company-wide settings there once instead of in each organization's settings. Those settings include single sign-on, directory sync (SCIM), domain verification, groups, and Compliance API keys.